**My understanding is that when a patent looks lapsed, the claude-for-legal FTO triage still leaves the final call to a lawyer. Is that correct?**

Yes. Under the `fto-triage` skill in Anthropic's ip-legal plugin, when a patent appears expired, abandoned or unenforceable, an attorney confirms its in-force status, and the triage does not. The memo can record what it found: its "Patents identified" table has an in-force column filled with yes, no or unverified. Where maintenance fee status isn't available, the skill tells Claude to write "maintenance fee status not verified from search result — confirm in PAIR before relying on in-force status." Either way, the confirmation that a patent no longer stands in the way belongs to the attorney.